# Zoom Meeting scopes sorted by action

A Zoom granular OAuth scope names a product area, an action and a resource, separated by colons. Sorting entries from the Zoom plugin's `granular-scopes.md` (partner-built for Claude, in anthropics/knowledge-work-plugins) by their action word shows how the same four actions recur across polls, PAC accounts and SIP Connected Audio.

**`read`** appears on get and list endpoints. A single meeting poll is fetched with `meeting:read:poll`, and "List meeting polls" uses `meeting:read:list_polls`. "List a user's PAC accounts" uses `pac:read:list_pac_accounts`. In SIP Connected Audio, internal numbers are listed with `sip_connected_audio:read:internal_numbers` and internal call-out countries with `sip_connected_audio:read:callout_countries`.

**`write`** appears on endpoints that create or add. One poll is created through `meeting:write:poll`, and "Perform batch poll creation" goes through `meeting:write:batch_polls`. Adding internal numbers takes `sip_connected_audio:write:internal_numbers`, and adding call-out countries takes `sip_connected_audio:write:callout_countries`.

**`update`** covers `meeting:update:poll` and `sip_connected_audio:update:internal_numbers`. Internal call-out countries have no update endpoint in the table, as they are only listed, added and deleted.

**`delete`** covers `meeting:delete:poll`, `sip_connected_audio:delete:internal_numbers` and `sip_connected_audio:delete:callout_countries`.

Suffixes differ across these groups. The six `meeting:` poll scopes above and the PAC scope are each listed three ways, bare, with `:admin` and with `:master`, so the PAC endpoint also has `pac:read:list_pac_accounts:admin` and `pac:read:list_pac_accounts:master`. The internal number and call-out country scopes are listed two ways, with `:admin` or `:master`, as in `sip_connected_audio:write:internal_numbers:admin`.

List endpoints are also named differently. The poll and PAC list scopes put `list_` in front of the resource, while these SIP Connected Audio list scopes use the plain plural resource name.